The Verification Portal accepts sign-ins only through the Console for companies on Claude Platform on AWS or Claude Models on Google Cloud (Anthropic managed). To apply for Enterprise Frontier Safeguards (beta), open the Console's Grants or Programs page and click **Open Verification Portal**. Sign in, click **Apply** on the **Enterprise Frontier Safeguards** card, click **Start application**, and follow the prompts. Anthropic sends the decision by email, but on these two platforms the email might not reach you, so check the portal as well.